**Our MCP server stores plan codes like "p1" and "p2", but we'd love users to see friendly names. We used `enumNames` before. Is there a more standard way?**

Yes: `TitledSingleSelectEnumSchema`, from SEP-1330, the Model Context Protocol (MCP) proposal created on 2025-08-11. It is the standards-compliant replacement for `enumNames` and describes a single-select enum whose values have titles:

```typescript
export type TitledSingleSelectEnumSchema = {
  type: "string";
  title?: string;
  description?: string;
  oneOf: Array<{
    const: string; // Enum value
    title: string; // Display name for enum value
  }>;
};
```

Each entry in `oneOf` pairs a value with its label. For your case, an entry would be `{ "const": "p1", "title": "Starter" }`, where `const` is the enum value and `title` is the display name. SEP-1330 preserves the design as accepted, and the current MCP specification has the authoritative requirements.